`/ip-legal:cold-start-interview` runs the setup interview for the ip-legal plugin in Anthropic's claude-for-legal repository, and it can resume an interview that was paused. If the command is run again and finds a paused configuration, the skill tells Claude to greet the user with: "Welcome back. You paused at [section]. Your earlier answers are saved. Pick up where we left off, or start over?" Questions the user has already answered are not to be asked again.